Customers of an online bike shop watch chat replies appear gradually. Occasionally, in very long chats, a block opens in the stream and then a large chunk arrives all at once. The developer suspects a buffering bug in a proxy.

The shop has enabled threshold compaction, a beta Messages API feature (header `compact-2026-01-12`) that summarizes older context at a token trigger, and this pattern is how its `compaction` block streams. Unlike a text block, it produces exactly three events:

1. A `content_block_start` event.
2. One `content_block_delta` containing the complete summary.
3. A `content_block_stop` event.

No intermediate pieces of the summary are streamed. The widget can show a waiting indicator when the `compaction` block starts and clear it when the single delta arrives. The summary itself should not be displayed to customers, because it can include confidential values.